While comparing sample workflows for three clouds, Chidi, a platform engineer at a ticketing company, notices that each has the same middle step between the cloud login and the Claude assistant. He wants to know what it does and which secrets it needs.

That step generates a GitHub App token. The Claude Code Action (`anthropics/claude-code-action`) example workflows for Amazon Bedrock, Google Vertex AI and Microsoft Foundry with OIDC (OpenID Connect) each include it. It has the id `app-token`, uses `actions/create-github-app-token@v2`, and reads the secrets `APP_ID` and `APP_PRIVATE_KEY`:

```yaml
- name: Generate GitHub App token
  id: app-token
  uses: actions/create-github-app-token@v2
  with:
    app-id: ${{ secrets.APP_ID }}
    private-key: ${{ secrets.APP_PRIVATE_KEY }}
```

To match the examples, Chidi places it after the cloud authentication step and before `anthropics/claude-code-action@v1` runs. The step is identical in all three, so he can reuse it unchanged.